**Removing state when an engagement ends**

Stored notes and form drafts for an engagement are dropped once it ends in the Zoom Contact Center web example that ships with Claude's partner-built Zoom plugin (anthropics/knowledge-work-plugins). Two conditions must both hold: the event's `engagementStatus.state` is `"end"`, and a current engagement ID exists. Only then is the entry removed from `stateByEngagement`, the map keyed by engagement ID. Whatever the state is, the app renders again with it. This logic belongs to the `onEngagementStatusChange` listener:

```javascript
zoomSdk.addEventListener("onEngagementStatusChange", (evt) => {
  const state = evt?.engagementStatus?.state;
  if (state === "end" && currentEngagementId) {
    stateByEngagement.delete(currentEngagementId);
  }
  render(currentEngagementId, state);
});
```